Claude Academy, the learning site for Claude and AI at academy.claude.com, lets anyone browse its courses and tutorials on the web without signing in. Two features do need an account: tracking progress and earning completion badges. To use those, a learner selects Sign in and uses their Claude account.